**Q: I assumed Claude Code deep links only work when someone clicks them in a browser. I'd like one behind a shell alias. Out of luck?**

Clicking is optional. A deep link, the `claude-cli://` URL that starts a Claude Code terminal session, can be opened from a shell script, an alias or automation. Call your operating system's URL-opening command with the link as the argument: `open` on macOS, `xdg-open` on Linux, `Start-Process` in Windows PowerShell. On macOS, for example:

```bash
open "claude-cli://open?repo=acme/payments&q=review%20open%20PRs"
```

These commands rely on the `claude-cli://` handler that Claude Code registers on the machine, so registration must have happened first. When the call succeeds, a new terminal window opens with Claude Code running and the prompt pre-filled. The prompt is sent only when you press Enter.